Whether a tool call from Claude is safe to run depends on why the response ended. If it ended for some reason besides a request to use tools, the call may have been cut off partway, and a Go program that manages the loop itself should leave it unexecuted. Anthropic's sample exits the loop in all such cases except a paused turn (`pause_turn`), which it resumes without running anything. The one value of `resp.StopReason` that allows execution in the Claude Go SDK is `anthropic.StopReasonToolUse`.

```go
if resp.StopReason != anthropic.StopReasonToolUse {
    break // do not execute tool calls
}
```